**From a confirmed model to a cycle time**

Getting machining time out of a CAD model takes five steps on the CAM path of `quote-build`, a skill in the Claude for Manufacturing plugin. Each `setups` row of the geometry estimate becomes one setup, with its machine class, stock, work coordinate system and an explicit stock-to-leave. Operations follow in `op_seq` order, each with strategy, tool, geometry selection and feeds. Generation begins with `generateToolpath`, the toolpath's points are read for a geometry check, and `getMachiningTime` reports each operation's cycle time. These five operations are defined in `cad-adapter.md`, the CAD adapter reference in the `design-space-explore` skill.